# How to check an on-demand compaction request before sending it

On-demand compaction is a beta feature of the Claude API in which your application asks Claude to summarize a conversation at a moment of its choosing. You send the conversation with `"compaction": {"type": "summarize"}` and the `compact-2026-09-04` beta header, and the response holds a single signed `compaction` block instead of a reply. Work through these five checks first.

1. **Confirm model support.** Call the Models API with the `compact-2026-09-04` beta header and read `capabilities.compaction` on the model you plan to use. In the C# and Go SDKs the field is `Capabilities.Compaction`.

2. **Make sure the conversation still fits.** The messages you want summarized must fit inside the model's context window. Schedule the request before the conversation grows past that size.

3. **Reuse the system prompt and tools.** Send the same ones that the rest of the conversation uses. On a model with preserved thinking, a different system prompt or tool list invalidates the thinking in any turns you keep.

4. **Finish open tool calls.** Look at the last `assistant` turn. If it ends in a tool call, that turn's tool results have to be sent first, or the API rejects the request.

5. **Strip the fields that don't belong.** On-demand compaction and `context_management` cannot share a request. Also remove `stop_sequences`, `output_config.format`, and any `tool_choice` whose type is `any` or `tool`. These output controls would have no effect on a summarization call, and the API rejects them.

If your application builds every request from one shared set of parameters, give the compaction request its own copy. Keep the model, system prompt and tools in that copy, and delete the fields named in step 5.